**Troubleshooting: a bootstrap-delivered setting has no effect in Claude Desktop on 3P**

*Symptom:* The bootstrap server, the endpoint in `bootstrapUrl` that returns configuration to Claude Desktop on a third-party (3P) deployment, sends a key, but the app behaves as if it were absent. The labels on the key's reference entry point to several possible causes.

**The key is MDM only.** Values in the bootstrap response are ignored. Move the key to an MDM profile or the local configuration file, or to the profile alone if the description says "MDM profile only".

**The key is Admin Console only.** Nothing but the Enterprise Admin Console can set it, so an MDM profile or the local file will not help either.

**The key is Deprecated.** Third-party deployments no longer read it from anywhere. Delete it. A Beta label is different: it only says that the configured feature is in beta.

**The key is Origin-pinned.** A delivered URL is dropped unless it shares the origin of `bootstrapUrl`. Setting `bootstrapOidc` lifts the limit. Values from an MDM profile, the local file or the Enterprise Admin Console are never subject to it.

**The key is Consent required.** The delivered value waits for the user's approval, unless machine-scoped device management set the server's address. Values from an MDM profile, the local file or the console need no approval.

**Consent prompts appear unexpectedly.** Check `trustBootstrapDelivery` (boolean, since 1.26832.0), which overrides the consent default and skips the prompt for items such as sign-in addresses, inference endpoints, helper scripts and connectors. Left unset, it skips the prompt only when machine-wide device management set the bootstrap URL. On such a device, users are asked only if the key is `false`.